Six search tools and two fetch tools make up the toolset of one industry-data plugin in the Claude marketplace. The search tools are named `search_company`, `search_industry`, `search_industry_region`, `search_procurement`, `search_business_environment` and `search_segment_benchmark`. The fetch pair consists of `fetch_metadata` and `fetch_chapters`. Together these eight tools are what the IBISWorld plugin makes available to Claude.